An observability engineer at a fintech company feeds a dashboard from Terraform outputs that report when telemetry was last delivered and what the last failure was. After upgrading to version 0.2.0 of the Anthropic Terraform provider, she wants to know where those values now belong.

That release, dated 2026-12-15, added a read-only `delivery_health.traces` to `anthropic_beta_telemetry_destination` and its two data sources. It holds `last_error`, `last_error_at` and `last_success_at`. In the same version, the three attributes of those names directly under `delivery_health` were deprecated. They still held their values in 0.2.0, so her outputs kept working.

She should change her references to read the three attributes under `delivery_health.traces`. Version 0.3.0 (2026-12-16) then removed the deprecated fields from beta telemetry destinations as a breaking change.